Papers from NeurIPS, ICML, ICLR, CVPR, ACL and other major machine learning venues can be searched from Claude in one place, together with papers and preprints from arXiv and OpenReview. By the account of its Claude marketplace listing, the collection assembled from these origins comes to over 2.3 million items. The connector that searches it is Lacuna Research.